# Timeline: a Zoom .NET app on Windows, from build to join

The Zoom plugin's SDK wrappers guide, kept under `partner-built/zoom-plugin` in `anthropics/knowledge-work-plugins`, shows a C# desktop app that uses Zoom's native SDK through a C++/CLI wrapper. Its events fall in this order.

**At build time.** The managed C# project references `ZoomVideoSDK.Wrapper.dll`, a mixed-mode assembly written in C++/CLI. The native `videosdk.dll` is one step further away: the wrapper loads it, with its dependencies, dynamically at runtime. The chain therefore runs from C# app to wrapper to native SDK.

**Right after the build.** A post-build event copies every DLL from the solution's `sdk\x64\bin` folder into the output directory:

```batch
REM Copy SDK DLLs to output directory
xcopy /Y "$(SolutionDir)sdk\x64\bin\*.dll" "$(OutDir)"
```

**When the window is constructed.** The WPF example's file starts with `using ZoomVideoSDK.Wrapper;`. After `InitializeComponent()`, the `MainWindow` constructor takes the wrapper's single shared instance and hooks up a status handler:

```csharp
public MainWindow()
{
    InitializeComponent();

    _sdk = ZoomSDKManager.Instance;
    _sdk.SessionStatusChanged += OnSessionStatusChanged;
}
```

**When the user clicks join.** `JoinButton_Click` begins with `_sdk.Initialize(@".\sdk\x64\bin")` and stores the boolean it returns. A false result ends the handler with no attempt to join. A true result leads to `_sdk.JoinSession`, called with three named arguments: `sessionName` from `SessionNameTextBox.Text`, `token` from `JwtTokenTextBox.Text` (the JWT token box), and `userName` from `UserNameTextBox.Text`.